**What is the Mapbox connector in the Claude marketplace?**

It is a listing in the Claude marketplace, found at claude.com/marketplace/plugins/mapbox-mcp, that links Claude to the location infrastructure Mapbox runs. A connector here is an add-on that gives Claude access to an outside service, and this one lets Claude work with Mapbox's live maps, place search, routing and current location data. The tagline on the listing reads: "Location infrastructure for AI. Build maps, dashboards, and apps with live location data." An "Add to Claude" button on the page is how you add it.